Side-by-side comparison is the selling point of a restaurant site-selection tool, but its sublease summaries come back in different layouts, and missing terms simply vanish from some of them.

Anthropic's prompt pattern for consistently structured summaries, used with Claude Opus 5.6, addresses both symptoms. In Python, with `details_to_extract_str` holding one detail per line and `text` holding the agreement:

```python
prompt = f"""Summarize the following sublease agreement. Focus on these key aspects:

{details_to_extract_str}

Provide the summary in bullet points nested within the XML header for each section. For example:

<parties involved>
- Sublessor: [Name]
// Add more details as needed
</parties involved>

If any information is not explicitly stated in the document, note it as "Not specified". Do not preamble.

Sublease agreement text:
{text}
"""
```

The list names what to extract, and the XML header example shows the layout. "Not specified" marks gaps in the document, the no-preamble instruction asks Claude to skip introductory text, and the document comes last.